Reconnecting and tailing is the pattern for rejoining a Claude Managed Agents session in progress. An event stream delivers only what occurs after it opens, so the pattern merges listed history with live events in three steps: open the stream and let it buffer, list past events, then read the live stream and drop duplicates.

```php
$streamingClient = new GuzzleHttp\Client(['stream' => true]);
$stream = $client->beta->sessions->events->streamStream(
    $session->id,
    requestOptions: ['transporter' => $streamingClient],
);

$seenEventIds = [];
foreach ($client->beta->sessions->events->list($session->id)->pagingEachItem() as $event) {
    $seenEventIds[$event->id] = true;
}

foreach ($stream as $event) {
    if (isset($seenEventIds[$event->id])) {
        continue;
    }
    $seenEventIds[$event->id] = true;
    // handle the new event
}
```